Two teams at a film post-production house each have their own Claude organization. The subtitling team's organization filed the application that Anthropic approved, and the visual effects team assumes that a company-wide approval reaches its shot-notes assistant automatically.

On Claude Platform, it doesn't. An organization can't use Enterprise Frontier Safeguards (EFS, in beta) until it is linked to the company in the Verification Portal, Anthropic's site for applying to programs. The effects team's organization therefore needs to be linked during setup, which starts from **Enterprise Frontier Safeguards** under **Programs** at portal.anthropic.com. The company can't undo a link itself, so it should decide which organizations to link beforehand.

The company can also pick a new organization. In that case the portal usually creates it as the EFS terms are accepted, and finishing without the terms doesn't create one.